A sales manager at a small insurance brokerage notices that her agents bounce between a messaging window, their call history and their customer records, and that the records often fall behind what was actually said. She asks whether any Claude plugin is aimed at that gap.

The Allo listing on the Claude marketplace describes Allo as "an AI-powered sales communication connector that keeps your conversations and CRM in sync without switching tabs." CRM here means the system where contacts and deals are kept. The description is the listing's own claim about the plugin. The listing supports it with a set of capabilities: sending and receiving SMS, pulling call transcripts and recordings, and managing CRM contacts and deals from inside Claude. The page where she can read this and add the plugin is claude.com/marketplace/plugins/allo.